Hidden comments arise in Security posture in claude.ai when an organization comes under data-handling settings that block saving comments, such as those of a HIPAA-ready Enterprise plan. A comment (the written answer saved with an attestation) that predates those settings stays stored, yet the Security posture page no longer shows it. The page protects such a comment by usually refusing to save when someone attests to the same control again.